**`temperature` and `top_p` are mutually exclusive**

`temperature` and `top_p` exclude each other in a Claude API request on version `2023-06-01`. Including both returns a 400 error, even if each is at its default. The rule covers Claude 4.7 and later models, Claude Mythos Preview, Claude Opus 4.6, Claude Sonnet 4.6, Claude Opus 4.5 and Claude Haiku 4.5. `top_k` isn't part of the conflict: on a model and setting that accepts it, it can accompany either field.